Caseworkers at a benefits agency reach their Windows desktops remotely, from three hosted pools. The engineer who runs those pools is asked to give everyone Claude's agentic features in Claude Desktop for Claude for Government, and he suspects that the pools may not all behave alike.

On virtual desktop infrastructure, each Windows desktop is already a virtual machine. Claude Desktop has to start its own virtual machine inside it for Cowork (the agentic workspace) and for Advanced file analysis in Chat. This works only where the hosting platform exposes nested virtualization to the desktops.

He runs the Cowork readiness check on one desktop in each of the three pools, as an administrator. Virtual desktop users get Cowork and Advanced file analysis in Chat only in pools where the check passes.